# Client-side fallback in the Claude SDKs

A request to Claude can end in a refusal, meaning the model declines to answer. Client-side fallback is an SDK feature that responds to a refusal by retrying the request on the next model in a list that the developer supplies. It is built as SDK middleware, which is code that runs around each request a client sends. The developer configures it once on the client, and the application's users receive an answer even though the application contains no retry code.

The feature is in beta. Its middleware handles calls to the SDK's beta Messages methods, which in Python means calls such as `client.beta.messages.create` and `client.beta.messages.stream`.

The retry sequence is ordered. Once a model refuses, the middleware forwards the original request to the following model in the list, and it continues until a model answers or no models remain. If all of them decline, the caller receives the final refusal as a response. No error is raised for that case.

A caller can tell what happened by inspecting the result. The response carries the name of the model that produced the answer, and `fallback` blocks mark each point where one model handed over to another. Server-side fallback, where the API performs the retry itself, reports the outcome in the same two ways.

Seven SDKs include the middleware: Python, TypeScript, C#, Go, Java, PHP, and Ruby.